**Confirming that a new MCP server was saved and connected**

Two checks follow adding an MCP (Model Context Protocol) server to Claude Code. For the first, read the output of `claude mcp add` or `claude mcp add-json`: a message saying `was not saved` or `may not have been saved` signals trouble writing the configuration, while a line beginning with `Added` means the write went through. The second check concerns the connection, and the tool for it is `claude mcp get`. For a server named `notion`:

```bash
claude mcp get notion
```